To prompt a check that tests were run, the build succeeded and documentation was updated before the agent finishes, a rule in Anthropic's hookify plugin can pair that checklist with the regex `.*`. The rule has to match at the point when the agent wants to stop. Completion checklists of this kind, along with process enforcement and reminders about required steps, are the uses the writing-hookify-rules skill gives for the `stop` event.

```yaml
event: stop
pattern: .*
```